Before a newsroom-software vendor starts storing its publishers' retained Claude prompts in its own Google Cloud bucket, the team lead has to decide which Anthropic account to use and who will run the setup. A developer without admin rights has volunteered.

Enterprise Frontier Safeguards (EFS) on Claude models on Google Cloud (Google managed), in beta (Google Cloud's Preview), sets conditions for a platform, which is a company serving Claude to its own end customers. The Anthropic organization has to be on the Claude Console at platform.claude.com. It must have been created as a company, and one created through Google Cloud Marketplace doesn't qualify. The person doing the setup needs the Organization Admin role in that same organization.

The lead should confirm how the organization was created, then hand the job to an Organization Admin or get the volunteer that role.